**Cleanup routine for lapsed credentials on a Claude Enterprise MCP tunnel**

*Our habit is to let old tokens and CAs lapse and never touch them again. Any downside?*

You will eventually run out of slots. On a Claude Enterprise MCP tunnel, expiry doesn't remove a credential from the count; only revocation does. A tunnel holds at most 2 certificate authorities (CAs), and every CA certificate that isn't revoked counts, including expired ones. At that maximum, claude.ai shows "Limit of 2 certificates reached" or setup fails. Tokens behave the same way: the maximums are 20 connect tokens and 20 setup tokens per tunnel, and each token counts until it is revoked, even after it has expired. Add revocation of unused credentials to your routine.